**Q: We switched our federation rule to all workspaces for convenience. What could break in the token exchange?**

Two workspace checks matter in Workload Identity Federation, because every federated Claude API token is scoped to one workspace.

First, a rule enabled for all workspaces, or for more than one, requires the exchange request to set `workspace_id` to one of them. Without that, the exchange fails. Clients that worked while the rule covered a single workspace may be affected, since a single-workspace rule scopes the token to that workspace by itself.

Second, the rule's target service account must be a member of the token's workspace. Enabling the rule everywhere is a separate matter from membership, and the exchange fails if the service account doesn't belong to the selected workspace.